**Give me the short mapping: which piece of Claude's orchestration mode example does each production upgrade address?**

The Python example, which fans work out to parallel subagents through a Workflow tool, is deliberately small. A harness for real workloads typically makes three additions, each aimed at a different part:

- **Sandboxed orchestration scripts** go beyond the flat list of subtask strings. The model emits a short program with branching, loops and reduce steps, and it runs in an isolated interpreter.
- **Durable journaling** replaces the local JSON file with a store that survives process restarts and is safe under concurrent writers across machines.
- **Budget enforcement** extends subagent counting from a single Workflow call to the whole session, with a hard cap.

The example's bash tool also has no sandbox, so add one before any use beyond local experimentation.